# Review notes: a change meant to block an internal host from Claude Code sessions

**Change under review.** The team runs Claude Code sessions on runners that connect through a self-hosted Agent Proxy, an HTTPS proxy. The change adds `billing.example.internal` to `deniedDomains` in Claude Code's sandbox settings and touches nothing else. Its description reads, "Sessions can no longer reach the billing host."

**Comment 1: the description overstates the effect.** Sandboxed shell commands are what the sandbox lists apply to. Claude's WebFetch tool can go on reaching the billing host if the proxy permits it, and this change leaves the proxy's configuration as it was.

**Comment 2: those fetches can carry a credential.** The Agent Proxy adds a host's credential to WebFetch requests too. If a credential is set up for the billing host, Claude's WebFetch calls to it include that credential.

**Comment 3: requested change.** Block the host at the proxy, and verify that our runners remain under the runner egress rule, which covers their outbound traffic. Keeping sessions away from a host calls for both parts.

**Comment 4: if we also want WebFetch gone.** The tool can be switched off by adding `WebFetch` to `permissions.deny`:

```json
{
  "permissions": {
    "deny": ["WebFetch"]
  }
}
```

This entry belongs in the managed settings that reach these sessions. It turns off the whole tool, so sessions lose WebFetch for every host and not only for billing. It is a separate decision from blocking the host.

**Verdict.** Changes requested: add the proxy-level block and correct the description.